**`error_code` may be missing from a thread 400**

`error_code` identifies five message thread failures, yet some thread 400s arrive without it. Message threads are a Claude Messages API beta (header `message-threads-2026-08-12`) in which a continue request adds new messages to a stored conversation. One uncoded case is a continue request that lacks `previous_message_id`:

```json
"thread": {"type": "continue"}
```

Another is a continue request that includes `system` or `tools`. Error handling needs a path for a 400 in which the code is absent.